# Questions and Answers: How Work Reaches Claude and Lawyers at Anthropic

These answers follow Anthropic's guide "How Anthropic's Legal team uses Claude," which describes the company's own legal workflows.

**How does Claude get access to earlier privacy impact assessments (PIAs)?**
The legal team uses MCP servers as the connection between Claude and a Google Drive folder of prior PIAs. Alongside that connection sits a Skill capturing the company's format and the issues to check in each new assessment. By Anthropic's account, starting each PIA from scratch had been tedious even though assessments followed similar patterns.

**Where do contract reviewers interact with Claude?**
One place is the document itself. The team configured Claude to work inside Google Docs and leave comments with suggested edits in real time. A reviewer can ask there whether a piece of language meets the company's standard and get an immediate answer.

**How do lawyers receive conflict-of-interest recommendations?**
They arrive through Slack. An employee completes the Outside Business Activity Request Form, giving a department, a manager, and a description of the proposed activity. Claude analyzes that submission against the conflict-of-interest policy framework and sends lawyers a recommendation for approval.

**What does a lawyer get when marketing content is submitted for formal review?**
Marketers first check their drafts with the Marketing Material Self-Review Tool. Content submitted afterward is triaged to the right lawyer, with the issues that the tool pre-flagged attached.